Halfway through building a preferences dialog, Ingrid hits a compile error. She typed the speaker-test accessor in lowercase like all its neighbours, and the compiler says no such member exists.

The Zoom plugin's Windows API reference for the Zoom Video SDK lists five settings accessors on the main interface `IZoomVideoSDK`, and one of them starts with a capital G:

```cpp
virtual IZoomVideoSDKAudioSettingHelper* getAudioSettingHelper() = 0;
virtual IZoomVideoSDKVideoSettingHelper* getVideoSettingHelper() = 0;
virtual IZoomVideoSDKShareSettingHelper* getShareSettingHelper() = 0;
virtual IZoomVideoSDKTestAudioDeviceHelper* GetAudioDeviceTestHelper() = 0;
virtual IZoomVideoSDKNetworkConnectionHelper* getNetworkConnectionHelper() = 0;
```

Ingrid should write `GetAudioDeviceTestHelper()`. The word order also differs between the method and its result: the method says "AudioDeviceTest", while the returned type is `IZoomVideoSDKTestAudioDeviceHelper*`. The audio, video, share and network accessors keep the lowercase `get`.